**`address_book_unit` and `address_book_contact`**

`address_book_unit` and `address_book_contact` are the scope resources for address book units and address book contacts in Zoom Contact Center. The Zoom plugin's granular OAuth scopes reference combines each with the `read`, `write`, `update` and `delete` actions, producing scopes like `contact_center:write:address_book_unit:admin` and `contact_center:delete:address_book_contact:admin`. The list endpoints need scopes of their own:

```
contact_center:read:list_address_book_units:admin
contact_center:read:list_address_book_contacts:admin
```